An operations analyst, Leila, maintains a Claude Code plugin that creates tasks in Asana for her department. The tools show up, yet every attempt to create a task comes back with an error.

The plugin-dev toolkit's mcp-integration guide in `anthropics/claude-plugins-official` treats this as "Tool Calls Failing", separate from tools that are missing altogether. For failing calls to MCP (Model Context Protocol) tools it names four checks: that authentication is valid, that parameters match the tool schema (the description of the inputs a tool accepts), that required parameters are provided, and that the debug logs have been read.

Leila confirms she is authenticated to Asana, compares her parameters with the schema that `/mcp` displays, makes sure no required one is absent, and reads the logs from:

```bash
claude --debug
```